**Coordination state versus loop state in plugin settings files**

Agent metadata on top and a task assignment underneath: that layout describes a file meant for coordinating agents, and according to the comparison in the plugin-dev plugin-settings reference it is `.claude/multi-agent-swarm.local.md`, used by the multi-agent-swarm plugin. Loop configuration in the YAML frontmatter and a prompt to repeat in the markdown body describes a file that tracks loop iteration state instead. The same comparison assigns that second layout to `.claude/ralph-loop.local.md`, which belongs to the ralph-loop plugin for Claude Code.